An error in a settings file can make Claude Code pause its retention sweep, the cleanup of old transcripts and session data, because the retention period can't be safely determined. An organization that wants the sweep to keep running despite errors in a lower-priority settings file can supply the period through managed settings. Once managed settings provide `cleanupPeriodDays`, Claude Code sweeps at the managed number of days regardless of those errors.